**What are the teachers supposed to do with the workbook during my pK-12 AI Fluency session, and do they get to keep what they write?**

Participants use it to follow along with the workshop. The learner workbook in Claude Academy's "AI Fluency for pK-12: Train the Trainer" kit lets them review key points and work through the exercises as the session goes. Their answers can leave with them: each participant can download or print their responses to keep after the session ends. As the facilitator, you give them the workbook, which is located in the last lesson of the course.